Usage and cost data for a Claude Enterprise (claude.ai) organization is reachable with a key that has the `read:analytics` scope, sent to the beta Usage and Cost Analytics API. Core administration is narrower for these organizations than for Claude Console organizations, since only the members, invites, and organization info endpoints of the core Admin API apply. The credential for such calls is made in claude.ai and is named the Enterprise Admin API key.